**`locationMetadataEnabled`, `incognitoChatsEnabled`, `keepAwakeEnabled` and `developerModeEnabled`**

These four managed-configuration keys are in the Capabilities category of Claude Desktop on 3P (third-party). `locationMetadataEnabled` is labeled Location metadata in the app, and `incognitoChatsEnabled` is labeled Allow incognito chats. `keepAwakeEnabled` appears as Allow keep awake, and `developerModeEnabled` appears as Allow Developer Mode. Every one has the Admin Console badge, so it also works with Admin Console deployments.